**Q: Claude keeps opening its own browser in the desktop app's side panel, but I'd rather it use Chrome. Where do I change that?**

Set **Preferred browser**, which decides which browser Claude opens first when your Team or Enterprise organization has both turned on. Its location depends on your layout:

* **Settings > Capabilities**, under **Where Claude works**.
* **Settings > General**, under **Tasks**, if you don't see the **Where Claude works** section.
* **Settings > Cowork**, in the legacy layout where the message box shows **Chat** and **Cowork**.

The two choices are **Built-in browser** and **Chrome (Claude in Chrome)**. Pick the second one to have Claude start with the Chrome extension.